**What a new Claude Enterprise contract gives each user**

A company signing a Claude Enterprise contract now does not choose between a chat-only seat and a seat with coding tools. Each seat holder gets Chat, Claude Code and Cowork, among other things, through one seat type, while the tokens they consume are charged apart from the seat fee. This all-in-one seat, which newly signed contracts use, is known as the single Enterprise seat.